Each morning, a developer at a craft brewery exports tank readings from a vendor's service and pastes them into an agent's prompt. By noon the numbers are stale, and she wants the agent to fetch them itself.

Claude Managed Agents covers this with the MCP connector. It links an agent to Model Context Protocol (MCP) servers, which give access to external tools, data sources and services through one standardized protocol. If the vendor offers such a server, she declares it by name and URL when creating the agent.

The connector is in beta and uses the header `managed-agents-2026-04-01`. It is not eligible for zero data retention (ZDR), with self-hosted Managed Agents under Legacy ZDR as the one exception. Sessions are stateful resources, so the transcripts of her brewing sessions persist until she deletes them.